**Our console errors are a pain to trace back. Am I right that Claude's Chrome DevTools plugin reads them with source maps applied? What other debugging does it handle?**

Yes. The Chrome DevTools plugin (chrome-devtools-mcp), listed in the Claude marketplace, reads console messages with source-mapped stack traces. Its other tools for network analysis and debugging inspect network requests, capture screenshots, take DOM snapshots of the page's document structure and execute JavaScript in the page context. All of this happens in a live Chrome browser. A prompt such as "Check the console for errors after submitting the form", taken from the plugin's listing, puts the console tooling to use.